Session transcripts remain stored until deleted, since a session in Claude Managed Agents is a stateful resource. Only self-hosted Managed Agents under Legacy ZDR form an exception to the rule that zero data retention (ZDR) is unavailable here. These terms hold for the Claude API beta, with header `managed-agents-2026-04-01`, that lets agents get MCP server tokens under their own identity. That beta is workload authorization grants, and the form at https://claude.com/form/workload-authorization-grants is where to ask for access to test a server.